# Worked example: three surprises while running Claude Code Remote Control as a service

Priya wants Claude Code's Remote Control server, the `claude remote-control` process that starts sessions, to run as a service under a dedicated account. Her service definition contains:

```bash
claude --verbose remote-control --settings /path/to/settings.json
```

**First launch.** The service reports `Remote Control did not start: "Enable Remote Control?" got no answer.` The command asked its first-run question, but under a service standard input ends before anybody can respond. Priya opens a terminal as the dedicated account, since it must be the user the service runs as, runs `claude remote-control`, and types `y`. The question won't be asked again.

**The leading flag.** She wonders whether `--verbose` will block startup, because it sits before the verb. It doesn't. Claude Code ignores global flags there that are harmless to drop, including `--verbose`, `--model`, and a `--session-id` or `--plugin-dir` that a wrapper program injects. She notes the limit, though: any global flag Claude Code doesn't yet recognize as harmless causes a refusal, which can happen with a flag from a newer release until a later one marks it harmless.

**An edit while the server runs.** Later she changes the settings file, and the next session fails:

```text
Session failed: Error: The settings file /path/to/settings.json has changed since Remote Control started, so this session did not start.
```

Priya wants her edit to apply, so she stops the server and runs the identical command again. Had she preferred the original settings, she would have restored the file's earlier contents and rerun the command if it had exited.